**I figured the Perspective AI connector was read-only, so Claude can look at my studies but not alter them. True?**

No, the Perspective AI connector lets Claude make changes. Claude can create invite links for participants. It can send results to Slack, HubSpot, Gmail or a webhook through automations that you set up. It can also overwrite a study's settings and permanently delete automations. The last two deserve attention before you ask for them: overwriting replaces the settings a study had, and the deletion of an automation is permanent. Perspective AI's Claude marketplace listing spells these out under what Claude can change.